**MCP servers: where they run with the Claude Agent SDK**

An MCP server supplies external tools to an agent through the Model Context Protocol (MCP), an open standard for connecting AI agents to tools and data sources. With the Claude Agent SDK, such a server can run in one of three ways. It can be a local process, it can be reached over HTTP, or it can execute directly within the SDK application itself.